An interactive interface appearing where you expected printed results is normal for the Anthropic CLI (`ant`), the command-line client of the Claude API. It happens with list and retrieve commands run at a terminal with `--format` left out, and before `ant` 2.17.0 it happened with `stream` commands too. The interface is the CLI's TUI, named `explore`. On a list, naming a format gets printed output back:

```sh
ant models list --format json
```